The metrics-review skill in Anthropic's product-management plugin defines two of its dashboard anti-patterns by what they measure. Vanity metrics are metrics that always go up but do not indicate health; its examples are total signups ever and total page views. Output dashboards measure team activity, such as tickets closed and PRs (pull requests) merged, instead of user and business outcomes.